**The Krea plugin for Claude: what it contains**

Krea is a plugin listed in the Claude marketplace at claude.com/marketplace/plugins/krea. Its listing sums it up in one line: "Krea AI skills: generation workflows, marketing creative, product motion, and packaging design." An "Add to Claude" link on the listing is how a user adds it.

The plugin bundles two kinds of component. One is a connector, named Krea, which connects to api.krea.ai. The others are four skills, each carrying a short description of the work it is meant for: faceless-video, krea-generate, krea-marketing, and krea-motion.

The faceless-video skill shows how specific those descriptions are. It creates finished videos made of several scenes and led by a narrator. The description lists six kinds of output:

- explainers
- documentaries
- educational stories
- myth or fairy-tale retellings
- kids stories
- narrated picture stories

Two words in that description set the skill's scope. "Finished" means the skill aims at a completed piece, and "multi-scene" means the piece runs across more than one scene. The description also draws a boundary on the other side: it says not to use faceless-video for a single clip. A narrated retelling of a fairy tale across many scenes falls inside the skill's scope, while one short standalone clip falls outside it.